A free-text answer in MCP elicitation (a tool's on-demand request for user input) can be given a `title` and `description`, bounded with `minLength` and `maxLength`, and tagged with a `format` of "email", "uri", "date" or "date-time". It can also carry a starting value. All of these are optional fields of StringSchema, whose `type` is `"string"`. The starting value is the TypeScript field that the Model Context Protocol proposal SEP-1034 (2025-07-22, Final) introduced:

```typescript
default?: string;
```

Later protocol revisions are not reflected in SEP-1034, so check the current specification and changelog for binding requirements.